SEP-2322, a Model Context Protocol (MCP) proposal created 2026-02-03 and now Final, described the operational complexity of a persistent storage layer shared across server instances to match elicitation responses (replies to a server's request for user input) with tool calls. Horizontally scaled deployments need distributed locking or consensus protocols. They also need garbage collection logic that decides when shared state can be removed. Aggressive cleanup lowers storage costs but shortens the time users have to respond, while gentler cleanup accommodates slow users and raises storage costs.